`GET /v1/organizations/workspaces` is the List Workspaces endpoint of the Claude API. A call to it returns the Workspaces that belong to an organization, delivered as a paginated list. Each page carries a `data` array of Workspace objects plus the cursor fields needed to request neighboring pages. Query parameters control the page size, the position in the list, and which Workspaces are included.